# Questions and answers: setup errors in Claude Platform OAuth

These answers cover the beta Claude Platform OAuth service at `auth.claude.com`. PAR means pushed authorization request, the call in which your back end submits authorization parameters.

**What does an ordinary PAR or token error look like?**
It is a JSON body with two fields, `error` and `error_description`.

**My PAR call returned `invalid_request`. What should I check?**
Some required parameter is absent or invalid. Confirm that you sent `state` and a PKCE challenge, and that `user_profile_id` refers to an active user profile in your organization.

**How do I learn why I got `invalid_client`?**
From the PAR or token endpoint, either the client ID is unknown or the client assertion (the JWT your identity provider signs to authenticate the app) failed a check. Open the app's **Client authentication history** in the Claude Console to see which check failed. That history excludes the revocation endpoint, so for an `invalid_client` there, compare the assertion with the required claims.

**Why did refreshing a billing connection give `invalid_scope`?**
One cause is a `scope` parameter, which such a refresh must not send. The error also appears when a scope isn't allowed for the app or when `billing:attribution` was removed from it. In the removal case, a code exchange consumes the authorization code as well.

**Is `unauthorized_client` the same as `invalid_client`?**
They differ. `invalid_client` concerns authenticating the app, while `unauthorized_client` says that the app isn't set up for this request. At the PAR and token endpoints, `unauthorized_client` leaves the code unspent and revokes no refresh token. If the revocation endpoint returns it, contact Anthropic support, or your Anthropic account team if you have one.